AppFolio is a medium-sized software company in North America that serves the real estate industry. It uses Claude in Amazon Bedrock for AI-assisted responses and task automation across Realm-X, the generative AI solution embedded in its platform. Anthropic's case study of the company says this helps AppFolio's property management customers save time on routine communication while keeping service secure and professional for the over eight million residents they serve.